A user's question can be answered with a tool that lives on a Model Context Protocol (MCP) server, with Claude choosing the tool and the application running it. Before Claude sees the question, the application fetches the server's available tools and sends them together with it. After Claude picks a tool, the application executes it and passes the result back, and Claude writes the reply to the user. Both the fetching and the executing go through the MCP client, the application's bridge to the server.